Iteration and refinement, meaning building on earlier exchanges to improve the work rather than accepting the first response and moving on, was the single strongest correlate of all other fluency behaviors in Anthropic's AI Fluency Index data from February 2026. On that basis the report advised Claude users to treat an initial response as only a starting point. Its suggested moves were to ask follow-up questions, push back on any parts that don't feel right, and refine what you are looking for. The relationship it found in Claude.ai conversations was correlational.